Getting Claude Code installed and running in minutes, and supplying it with the right context from the first day, are two practical skills for a developer new to this terminal coding tool. A related question is how Claude Code moved from autocomplete to autonomous agent, and what the change means for everyday development work. Anthropic takes up all of these topics in its on-demand webinar "Claude Code in an Hour: A Developer's Intro".